Monthly API credits on Claude Max, Ultra, and Team plans refresh with each billing cycle. New credits arrive shortly after the plan payment goes through, and on annual plans they arrive monthly. The credits don't roll over: any amount left unused expires at the end of the billing cycle.